**Detach Bundle (Claude Tag API, beta)**

Detach Bundle removes a Claude Tag Bundle from a Slack channel or a Slack workspace. The path names the Bundle with `bundle_id` and names the Bundle Target, which represents the attachment, with `target_id`. A repeated detach returns 404.

```http
DELETE /v1/organizations/claude_tag/bundles/{bundle_id}/targets/{target_id}
```